A hotel group is opening another property, and its provisioning script has to label the property's claude.ai project with code CC-4410. The cost category accepts only codes from an approved list, and this one isn't on it.

In Claude Enterprise, that category is a project tag key with `allow_any_value` set to `false`. The Admin API for project tags (beta) can add the missing value to its list. The call takes the tag key's ID, which starts with `tkey_`, and not its name. In the Python SDK:

```python
import anthropic

client = anthropic.Anthropic()

tag_value = client.beta.organization.apps.project_tag_keys.values.create(
    "tkey_011CApj74oBi3YEPAowfXi4W",
    value="CC-4410",
)

print(tag_value.value)
```

The client reads an Enterprise Admin API key from `ANTHROPIC_API_KEY`, and the key needs the `write:project_tags` scope. The SDK sends the `ce-project-tags-2026-10-09` beta header. Everyone in the organization can see tag values, so the code must hold nothing sensitive.